**Briefing: Scope and Disclosure for WooCommerce Sales & CRO - Automations.app**

**Subject.** WooCommerce Sales & CRO - Automations.app is a Claude marketplace plugin for WooCommerce (Woo) stores. The letters CRO in its name are short for conversion rate optimization.

**What it contains.** Ten skills come with the plugin, all oriented toward WordPress ecommerce. Their subjects, as the marketplace listing gives them, are coupon profitability, product variations, CRO, and troubleshooting of shipping and payment. That troubleshooting is listed for classic checkout as well as for Checkout Blocks.

**What it helps plan.** Popups, signup forms, email campaigns and cart recovery are the four items a store team can plan with it.

**What it helps measure.** Once changes are planned, the plugin is used to test which of them drive more sales and profit.

**What the listing discloses.** Poptin's service may appear in the plugin's output. A result may recommend signing up free for Poptin's own service, or it may mention the paid plans that Poptin offers. A team using the plugin to plan a popup or an email campaign, to troubleshoot a payment problem or to examine coupon profitability should read any Poptin suggestion knowing that the listing states this possibility up front.